After a demo, a freelance consultant finds a leftover test entry in her client's store and wants it gone. She is working with the Memories (Amazon Bedrock) beta API on the Claude platform, where the operation for removing one memory is Delete a Memory. It uses the DELETE method:

```
DELETE /anthropic/v1/memory_stores/{memory_store_id}/memories/{memory_id}
```

The request names its target with two IDs: `{memory_store_id}` for the memory store and `{memory_id}` for the memory to delete. Three operations in this API share that path, so she checks the method before sending. GET on it is Retrieve a Memory, POST on it is Update a Memory, and only DELETE is the deletion. She substitutes the store's ID and the test entry's ID, then sends the request with DELETE.